**HTTP 503 from an eligibility list download**

Among the endpoint-specific errors for `GET /v1/user_profiles/eligibility_lists/{eligibility_list_id}/content` on the Claude API, two use status 404 and one uses status 503. This beta endpoint, named Download Eligibility List and open only to platforms approved by Anthropic, puts its codes in `error.details.error_code` and may return general HTTP errors as well. The specific code paired with 503 is `authorization_check_unavailable`.